Thirty minutes is too short a lifetime for a Claude Files API upload, and 120 days is too long. The permitted window runs from 1 hour (3,600 seconds) to 90 days (7,776,000 seconds), stated in whole seconds and measured from the moment of upload. Whatever number is chosen stays, since it cannot be edited afterward, and its passing does not guarantee that the file is deleted. In the Claude API Go SDK, that number goes in the `ExpiresInSeconds` field of `anthropic.FileUploadParams`.

```go
// f is an open text file
meta, err := client.Files.Upload(ctx, anthropic.FileUploadParams{
    File:             anthropic.File(f, "upload_me.txt", "text/plain"),
    ExpiresInSeconds: anthropic.Int(7776000), // 90 days, the maximum
})
```